**`overloaded_error` is temporary**

`overloaded_error`, sent with HTTP 529, means the Claude API is overloaded for the time being. It can occur when traffic is high across all users of the API. Status 529 has a second possible meaning for requests that include a JSON output schema: the API can't compile that schema right now. In that case, retry later.